An events marketer in Boston wants last week's campaign numbers posted in Slack just before her Monday standup. Her draft message to @Claude says only "every Monday at 9am", and a teammate stops her before she sends it.

The gap is the timezone. Claude Tag, which handles @Claude requests in Slack, runs its schedules in UTC, so a message that sets up a recurring post should say which timezone the hour refers to. She adds one word after the time:

```text
@Claude every Monday at 9am Eastern, post last week's campaign metrics as a chart: signups by campaign, week-over-week change, and a two-line note on anything unusual.
```

Now the schedule reads "every Monday at 9am Eastern". For this particular digest, her channel also needs a data warehouse connection, such as BigQuery or Snowflake, which Claude uses to run the metrics queries.